**Breakdown-diagnosis in Chain 4**

`breakdown-diagnosis` is step 1 of Chain 4 in the Claude for Manufacturing plugin. The chain is named "Breakdown to next report," and the skill's output feeds another skill, `daily-production-report`. Chain 4 pauses at step 4 by nature, because that step is a human working a physical machine. The diagnosis, a ranked list of likely causes for a machine failure, is advisory throughout the chain.